A weather-alert app runs its backend with `roles/claude.user` on Claude Models on Google Cloud (Anthropic managed). The developer reuses that identity for a monthly housekeeping script that pulls token consumption, lists registered encryption keys and counts flagged cases. All three calls come back as HTTP 403, although each one only reads.

Three groups of IAM permissions sit in `roles/claude.admin` alone among the predefined roles:

- Encryption keys: `externalKeys.*`
- Compliance (the Safety Cases API): `complianceReviewCases.*`, `complianceReviewNotices.list`, `complianceReviewItems.get`
- Usage reports: `usageAnalytics.list`, `costAnalytics.list`

Neither `roles/claude.user` nor `roles/claude.viewer` holds any of them, including the `get` and `list` ones. The Viewer role's read access covers workspace resources, while the Admin role adds the permissions checked on the Anthropic organization. The predefined role that fits the script is `roles/claude.admin`, granted on the Google Cloud project.